**We got `unauthorized_client` from Claude Platform OAuth during a token call. Did that burn the authorization code or kill the customer's refresh token?**

Neither. When the pushed authorization request (PAR) endpoint or the token endpoint of Claude Platform OAuth (beta) returns `unauthorized_client`, the failed request consumes no code and revokes no refresh token. The error says that your OAuth app isn't set up for the request you made. A code still has its usual 5-minute lifetime, though.

The revocation endpoint, `https://auth.claude.com/v1/oauth/revoke`, can return the same error with the same meaning. In that case, get in touch with Anthropic support, or with your Anthropic account team if you have one.